**Q: What does the hand-off summary from Anthropic's earnings-analysis skill look like?**

The skill, in the anthropics/financial-services repository, gives a template for delivering a finished earnings update. It states the result with revenue and EPS (earnings per share) variances, three takeaways, updated fiscal-year estimates against prior values, the rating, and the price target with its upside. A deliverables list and file name follow this part:

```
[Company] Q[X] [Year] Earnings Update Complete

Results: [BEAT / INLINE / MISS]
- Revenue: $X.XB ([beat/missed] by $XXM or X%)
- EPS: $X.XX ([beat/missed] by $X.XX)

Key Takeaways:
■ [Takeaway 1]
■ [Takeaway 2]
■ [Takeaway 3]

Updated Estimates:
- FY[Year]E Revenue: $XX.XB (prior: $XX.XB, [+/-]X%)
- FY[Year]E EPS: $X.XX (prior: $X.XX, [+/-]X%)

Rating: [MAINTAINED / RAISED / LOWERED] [RATING]
Price Target: $XXX (prior: $XXX) - [+/-]XX% upside
```